**So here's my sequence: I reply to the agent, expect it to pick things up, and the thread is idle again almost at once. Did my reply break something?**

The timing fits a known case. In Claude Managed Agents (beta) with async tools, an `exhausted` error from outside a model request can come while the server starts to run a thread again, which can be right after your answer or message. It's a `session.error` event whose `retry_status` has the type `exhausted`, and it can hit any thread, primary or not. The thread then goes idle.

Read the idle event next. `requires_action` means that a call still waits on you and the scripts stay open. `retries_exhausted` means that the server will end the open scripts when the thread next runs.